"Accessing Claude with the API" is the first module of the Claude Academy course "Claude with Google Cloud's Vertex AI". Its lessons begin with accessing the API, Vertex AI setup and making a request. They continue with multi-turn conversations, system prompts and temperature, and then cover response streaming, controlling model output and structured data. A quiz on accessing Claude with the API ends the module.